Claude Code mods are plugins made of JavaScript or TypeScript event handlers, and their purpose is to let you add a feature of your own to Claude Code. The additions can be panes, commands, or rules for tool calls. A pane that charts how full your context is after each request is one example of a feature that a mod can supply.